**Review: one Team owner's handling of a Claude support request**

Dana owns a Claude Team plan and contacted Anthropic support about a problem a colleague was having. Here is what she did, with review comments.

*First message: "One of my teammates keeps getting an error in Claude. Can you look into it?"*

**Comment:** This message invites a round of follow-up questions. A report made on someone else's behalf should open with that person's work email address, any error messages or screenshots, and when the issue started. A stronger version reads: "Reporting for sam@example.com. The error began Monday afternoon; the exact message and a screenshot are included."

*Dana left the support messenger open in a browser tab all day so she would not miss the answer.*

**Comment:** The tab could have been closed at any time. Chat and email are a single conversation in Claude support: each reply appears in the messenger and is also emailed. Answering that email continues the conversation with no need to return to the chat.

*She checked her personal inbox for replies.*

**Comment:** Replies go to the address on the Claude account that was signed in when the conversation started. Dana was signed in to her work account, so the work inbox is the one to check.

*Seeing nothing, she opened a second request describing the same error.*

**Comment:** This is the step most likely to delay her. A second request for one problem creates a duplicate that has to be re-triaged, which usually slows the answer. The rule is one conversation per issue. To follow up, she should reply in the existing conversation, either in the messenger or by email.